**Roles that administrators cannot edit or remove**

Some RBAC (role-based access control) Roles in a Claude Enterprise organization come from Anthropic, and both changing and deleting them are off limits to the organization's administrators. A tool that shows roles from the Claude API can identify these in the results of the beta List RBAC Roles endpoint, `GET /v1/organizations/rbac_roles`, which only Claude Enterprise organizations can use. Each Anthropic-provisioned role has a `source` object whose `type` is `"built_in"`.